**Q: Why can't the extraction agents in clinical-note-extract use any tools?**

Because the skill treats note text as untrusted. Its `extract-batch.js` workflow, in the healthcare plugin of anthropics/healthcare, starts one `note-extract-worker` agent for each note and gives those agents no tools. Each follows `references/rules.md`, and the workflow returns one schema-enforced record per note. A worker reports only what it read, such as `value`, `span` (the quoted source passage), `presence`/`temporality`/`experiencer`, `null_reason` and `unit`. It performs no checks of its own. All checking happens afterwards in the validation step, where spans are verified and each field's `check` is run.